Diego is writing a service that summarizes his design agency's weekly team calls on Zoom. He needs three things before he starts: the notifications that say a call's live stream has begun or ended, the field that tells one call from another, and the kind of app to create.

For Zoom meetings, the `zoom-rtms` skill in the partner-built Zoom plugin for Claude gives all three. Zoom Realtime Media Streams (RTMS) uses the webhook event `meeting.rtms_started` for the start and `meeting.rtms_stopped` for the stop. The payload identifies the meeting by `meeting_uuid`. The app type is a General App, which needs the RTMS feature enabled.

The start event matters because RTMS processing is event-triggered, and a backend waits for it before stream handling begins. Diego's service listens for `meeting.rtms_started` and reads `meeting_uuid` from the payload to know which call it is handling.